Sandboxes in the anthropics/claude-quickstarts NVIDIA OpenShell demo run without any cap on CPU, memory or disk. Two of those three can be capped with the `--cpu` and `--memory` flags of `openshell sandbox create`. One host setup hides a failure here: rootless Docker lacking cgroup delegation takes the two flags and then enforces neither limit. To hand such flags to the demo's `on-work.sh` script, which creates each session's sandbox, put them in `SANDBOX_CREATE_ARGS`.